`mcp-client-2026-11-21` is the beta header that turns on images from tools in the MCP connector, the beta Messages API feature that connects Claude to remote Model Context Protocol (MCP) servers. Some MCP tools produce images, for example charts or screenshots. When this value is the only MCP beta header on the request, Claude receives each image and the response carries it too. The exception is any image that the API leaves out, which is replaced by a `text` block.